**Q: My internal dashboard counts Access Transparency events and currently shows zero. I was going to caption it "No Anthropic processing." Is that accurate?**

That caption claims too much. Access Transparency records human views of covered content, meaning prompts and responses sent through the Claude Messages API or Claude Code on covered surfaces, as `anthropic_access` activities in the Compliance API Activity Feed. An empty feed tells you that no human at Anthropic has viewed that covered content. It says nothing about automated systems: Anthropic's safety systems and classifiers may well have processed the same content, since they do so without generating access events. A better caption is "No human views recorded." Remember too that events can take up to 2 business days to arrive.